Because Get Artifact Activity in the Claude API is a GET endpoint that expects the reporting day as a query parameter, a curl command has to deliver `date` in the query of `/v1/organizations/analytics/artifacts`. Writing the value as `-d 'date=2026-09-01'` does that when it is combined with one more option, curl's `-G` flag. The API key in the request needs the `read:analytics` scope.

```bash
curl -G https://api.anthropic.com/v1/organizations/analytics/artifacts -H 'anthropic-version: 2026-10-21' -H "Authorization: Bearer $ANTHROPIC_API_KEY" -d 'date=2026-09-01'
```